**Q: Example config for nested model access on a Claude Code runner host locked to one org?**

Put both keys in `managed-settings.json`, replacing the placeholder with your organization's UUID:

```json
{
  "forceLoginOrgUUID": "xxxxxxxx-xxxx-xxxx-xxxx-xxxxxxxxxxxx",
  "allowNestedModelAccessUnderForceLogin": true
}
```

`forceLoginOrgUUID` restricts login to that organization. `allowNestedModelAccessUnderForceLogin`, which needs Claude Code v2.1.327 or later, lets `claude -p` commands in the self-hosted runner's sessions use `--nested-model-access` on that host. If the machine has an MDM policy, set the key there instead, and if a `policyHelper` supplies the machine's settings, set it in the helper's output. This configuration belongs on runner hosts only. Any program on the machine can pose as the runner, so the forced login is no longer a security boundary.